RingCentral Phone's tool list on the Claude marketplace goes beyond calls, messages and contacts. It also names `platform_get_account_info_v2`, `platform_read_account_info`, `platform_list_administered_sites`, `platform_list_answering_rules` and `platform_list_extension_phone_numbers`. The same listing says the plugin is focused on personal communication workflows rather than account administration, provisioning or team-wide system management.